The clock on Mei's on-premises server drifts by several seconds. She worries that it will turn away legitimate calls from Claude to her lab's scheduling system, and she is tempted to switch off the time check altogether.

She should keep it and add a tolerance. Her service is a gateway for Claude Tag's Federated agent access, and it verifies the identity token, a signed JWT that names the organization and the agent making the request. The expiry check requires the `exp` claim to be in the future, allowing up to 60 seconds of clock skew. The `exp` value is set 10 minutes (600 seconds) after `iat`, the issue time, in seconds since the Unix epoch.

Expiry is one of five checks, alongside signature, issuer, audience and subject. If any of them fails, the gateway rejects the token with a generic 401 that doesn't echo it.